**Repeating only the failures worth repeating**

Some errors deserve another attempt and others should surface at once. The Zoom plugin's distributed meeting fallback architecture reference leaves that choice to a caller-supplied predicate: a false result ends the loop, and the most recent error is thrown. Otherwise the operation runs at most `retries + 1` times, sleeping for `backoff(i, baseMs, maxMs)` in between. Meeting creation uses it like this, allowing five calls in total:

```ts
const created = await retry(
  op,
  { retries: 4, baseMs: 300, maxMs: 5000 },
  (e) => [429, 500, 502, 503, 504].includes((e as any).status),
);
```

The function is `retry<T>(fn, opts, isRetriable)`, and its options type is `RetryOptions`.